**Decision guide: which tasks does Google Business Profile by Markifact cover?**

Someone who looks after a Google Business Profile and wants to do that work in Claude can check each task against the Claude marketplace listing for Google Business Profile by Markifact. This plugin, listed on claude.com, lets users manage reviews, posts and profiles in Claude. The listing refers to the underlying tool as Markifact's Google Business Profile MCP, and the answers below follow its claims.

*Do you need to see activity for each location?* The MCP reports per location, and the figures that the listing names are views, calls and directions.

*Are there reviews waiting for an answer?* Replying to reviews is one of the listed actions.

*Do you have something new to publish?* Both posts and photos can be published through the MCP, by the listing's account.

*Have the opening hours or other facts about the business changed?* Updating hours and business details is also listed.

*Do you want the final say before anything is altered?* The listing states that each change waits for the user's approval, and it says "every," so the condition covers review replies, published posts and photos, and profile updates alike.

As an example, an owner with two locations could use the plugin to look at calls, directions and views for each one, then have the hours updated for one of them. The report supplies information, while the hours update is a change and would wait until the owner approved it.